**Q: We moved our nightly Claude API jobs to batch processing, so refusals aren't something I have to plan for anymore, right?**

You still have to plan for them. On Claude Platform, a refusal is the response that you get when a model declines a request, and batches are one of the places where refusals appear. Threads, compaction and Managed Agents show them too.

A refusal response also carries fields of its own, so it has a defined shape for your code to read. Anthropic's "Refusal responses" reference lists those fields, says when a refusal arrives, and describes how one looks in each of the four contexts: batches, threads, compaction and Managed Agents. Read the part on batches before you write the code that processes your nightly results.